**Q: The Claude Tag admin console lists my agents' IDs somewhere, doesn't it? I want to paste them into the gateway config.**

It does not. The console does not list agent IDs, the `cagt_` identifiers at the end of a token subject. The **Connect a gateway** dialog in Claude Tag admin settings shows two other values. One is your organization's **Subject prefix**, `wimse://identity.anthropic.com/org/<YOUR_ORG_ID>/agent/`. The other is the **Control subject** that the connection check uses.

To get an agent's full subject with the Claude Tag custom gateway sample (anthropics/claude-tag-wif-gateway-sample), read it from the gateway's authorization log after the agent's first call. Copy it into your config only if it starts with the Subject prefix from that dialog.